The `anthropic-beta: efs-2026-10-01` header and its companion, `anthropic-version: 2026-10-21`, go on every cURL request that sets up customer-owned storage on Google Cloud Storage through the Claude Platform Admin API. Customer-owned storage, which keeps a workspace's Sealed Safety Data in your own bucket, belongs to Enterprise Frontier Safeguards (EFS), and EFS is in beta. The two dates differ, so copy each value exactly:

```
anthropic-version: 2026-10-21
anthropic-beta: efs-2026-10-01
```